Sensitive data locations & audiences is an entry in `autoMode.environment` for Claude Code's auto mode. It lists the buckets, databases, or paths that hold personal data, confidential business data, credentials, regulated data, or similarly sensitive material. For each location it also gives the audiences that the data may be shared with. With this entry filled in, the classifier protects those locations instead of guessing from content.